An open-source spreadsheet plugin ships with a long built-in prompt of formula guidance, and every company that installs it connects through its own Claude organization. The maintainer hopes that, with so many installs sending the same text, one company's request will make it cheaper for the next.

Claude prompt caching does not work across that boundary. Different organizations never share a cache, even when their prompts are identical. Each company's first request writes its own entry, and only that company's later requests can read it. On the Claude API, Claude Platform on AWS and Microsoft Foundry, the cache is further separated by workspace.

The plugin still gains from opting in with `cache_control` on the Messages API, because each customer repeats the guidance many times. Savings estimates should rest on one customer's own request frequency, measured against the default 5-minute lifetime.